**Design note: the settings that shape a breakout's main agent**

Besides choosing tools and sub-agents, a breakout's `config.py` in Anthropic's Agent SDK workshop (`anthropics/agent-sdk-workshop`, Python) exposes five settings. They fall into three groups.

*What the agent is told.* `SYSTEM_PROMPT` carries the main agent's instructions and is the place where most iteration happens. `DEFAULT_TASK` supplies the task shown when a participant presses Enter at the prompt. The defaults of these two vary, so there is no single value to memorize.

*Which model runs it.* `MODEL` selects the main agent's model. The default is `"claude-sonnet-4-6"`. The workshop names two alternatives: `"claude-opus-4-6"` when quality matters most and `"claude-haiku-4-5"` when speed does.

*How a run is displayed and bounded.* `VERBOSITY` controls whether tool calls are visible: `"verbose"` shows them and `"normal"` hides them. `MAX_TURNS` acts as a safety cap on the agentic loop.

The three settings with fixed defaults, written out explicitly:

```python
MODEL = "claude-sonnet-4-6"
VERBOSITY = "verbose"
MAX_TURNS = 30
```

*Path to the SDK.* A breakout's configuration travels in three hops. It begins in `config.py`, passes through `_build_options()` in `_shared/agent_base.py`, and arrives at the SDK as `ClaudeAgentOptions`. The function mirrors `build_options()` in `01-guided-demo/agent.py`, which belongs to the workshop's guided demo. Note the leading underscore, which only the breakout function has. The demo function is the flip-a-switch form of the pattern, while `_build_options()` extends it to agents assembled from a menu of components.